How long should a pre-call test run, and how long should it wait for a connection? A UX designer at a recruiting platform raises both questions about the Zoom check that candidates see before interviews.

Each has its own optional setting for Zoom's Probe SDK, the toolkit that runs the diagnostics. The probe-sdk skill reference in the partner-built Zoom plugin for Claude, in anthropics/knowledge-work-plugins on GitHub, lists `PROBE_DURATION_MS` for the probe duration and `PROBE_CONNECT_TIMEOUT_MS` for the probe connect timeout. Both are expressed in milliseconds and go in the app's `.env` environment file as app-level conventions.

The values are chosen by the developer's product policy, so the designer and her team decide them. For `PROBE_DURATION_MS`, the reference adds that defaults align with SDK guidance.